# Checklist: switching a workspace from one S3 bucket to another

Use this list when a workspace on Enterprise Frontier Safeguards (EFS, in beta) already stores Sealed Safety Data in your Amazon S3 bucket and should use a new one. The steps use the Admin API and the Python SDK.

1. **Register and activate the new bucket.** Registration gives you an External Storage, which is Anthropic's record of the bucket. Activation checks the setup:

   ```python
   client = anthropic.Anthropic()

   storage = client.beta.organization.external_storage.activate(
       "estrg_01SDCCSbTxrXDpWc1phhtcfK"
   )
   print(f"status: {storage.status.type}")
   ```

   Continue when the status is `available`.

2. **Leave the old bucket attached.** Detaching it first can send new Sealed Safety Data to Anthropic-managed storage.

3. **Change both fields together.** Update the workspace with the new ID in `inference_data_privacy.safeguards_storage`. If `transcripts_storage` (**Safety Case and Transcript storage** in the Claude Console) names the old bucket, set it in that request too, as type `external` with the identical ID. The new bucket must be one that can receive Transcripts and Safety Cases. Should either field fail a check, the whole request is stopped.

4. **Handle `storage_not_attachable`.** This code points to a skipped activation, or to an `external_storage_id` that names no External Storage in your organization. Correct whichever applies and send the request again. A different reason in the `message` is a matter for your Anthropic account team.

5. **Keep the old bucket and Anthropic's access to it.** The move takes time to apply, and after a one-request move between two S3 buckets, new Sealed Safety Data can still be written to the old bucket for a while. The move alone doesn't divert new data to Anthropic-managed storage. Taking a workspace off EFS is delayed as well.